The nda-review skill in Anthropic's commercial-legal plugin, published in the claude-for-legal repository, gives seven examples of checks that a team's NDA playbook typically covers: mutuality, term length, survival period, carveouts, governing law, restrictive covenants and fee-shifting. These are illustrations, not default positions. Claude takes the actual positions from the team's playbook in the plugin's CLAUDE.md config when it triages a non-disclosure agreement as GREEN, YELLOW or RED.